Priya is a backend developer who starts long refactors in Claude Code and then walks over to the whiteboard. She uses one alert sound for everything, so she can't tell whether Claude is waiting for her approval or has simply finished.

Claude Code's `Notification` hook fits, because it runs a handler when Claude Code sends a notification, and its matcher filters on the notification type. She adds one entry per type under `hooks.Notification`, each with its own script:

```json
{
  "hooks": {
    "Notification": [
      {
        "matcher": "permission_prompt",
        "hooks": [
          {
            "type": "command",
            "command": "/path/to/permission-alert.sh"
          }
        ]
      },
      {
        "matcher": "idle_prompt",
        "hooks": [
          {
            "type": "command",
            "command": "/path/to/idle-notification.sh"
          }
        ]
      }
    ]
  }
}
```

In her terminal session, `permission_prompt` fires once she hasn't typed for about six seconds after the prompt appears. `idle_prompt` fires about 60 seconds after Claude finishes responding, provided she hasn't typed since and no background agent is still running.